**One shareable view of live company data**

Live data held in a company's databases and software-as-a-service (SaaS) tools can be brought into a single shareable view by describing the dashboard that is wanted. The user supplies the description, and the platform does the building. This claim comes from the Claude Marketplace listing for an enterprise app-building product powered by Claude, whose name is Major.